**Code reading: two `s3:PutObject` statements in the EFS role policies**

Compare these excerpts from the review-only Terraform file for a customer-held Amazon S3 bucket with Enterprise Frontier Safeguards (EFS) on Claude Platform. Customers run only the file from the **Connect storage** dialog box.

```hcl
# TranscriptsWritesNamingTheKey, on transcripts/*
Condition = {
  StringEquals = {
    "aws:SourceIdentity"                             = "anthropic-efs-transcripts"
    "s3:x-amz-server-side-encryption"                = "aws:kms"
    "s3:x-amz-server-side-encryption-aws-kms-key-id" = aws_kms_key.retention.arn
  }
  Null = { "s3:if-none-match" = "false" }
}

# ReviewWritesCasesNamingTheKey, on review-cases/*
Condition = {
  StringEquals = {
    "s3:x-amz-server-side-encryption"                = "aws:kms"
    "s3:x-amz-server-side-encryption-aws-kms-key-id" = aws_kms_key.retention.arn
  }
  StringNotEquals = { "aws:SourceIdentity" = "anthropic-efs-review-removal" }
}
```

**What matches.** Both writes must ask for SSE-KMS and name the bucket's key by its full ARN.

**First difference: identity.** The transcripts statement accepts exactly one source identity, the purpose name that the caller sets. Every S3 statement of the transcripts role follows that `StringEquals` pattern. The review role's write, read and `s3:ListBucket` statements work by exclusion and turn away only `anthropic-efs-review-removal`.

**Second difference: taken names.** The `Null` line makes `If-None-Match` mandatory, so S3 refuses a transcript write onto a name that is already taken. Case files have no such condition. The review role's other write statement, `ReviewCreatesSummariesAndNotices` for `review-summaries/*` and `review-notices/*`, does require the header, along with the same encryption conditions and the same identity exclusion.

**The key grant behind both.** Each policy, like the verify policy, includes `EncryptAndDecryptThroughS3`. It allows `kms:GenerateDataKey` and `kms:Decrypt` on the bucket's key, conditioned only on `kms:ViaService` being S3. Source identity is not tested there.